**Getting a union type of Claude Code's built-in tool names (TypeScript Agent SDK)**

A union type covering names like `Agent`, `Bash`, and `Read` can be derived from a value that the Claude Agent SDK exports. Indexing works because the value is typed as a readonly tuple of string literals, sorted alphabetically. The resulting union has no MCP tool names and misses some built-in tools. The value is `BUILTIN_TOOL_NAMES`, which is in alpha and needs Agent SDK v0.3.301 or newer.

```typescript
import { BUILTIN_TOOL_NAMES } from "@anthropic-ai/claude-agent-sdk";

type BuiltinToolName = (typeof BUILTIN_TOOL_NAMES)[number];
```